Late in the evening, a senior associate wants a first draft of a committee paper even though the financing terms are unsettled and the downside case has not been modeled. He wonders whether Claude is supposed to fill the gaps with plausible numbers. The ic-memo skill in Anthropic's `anthropics/financial-services` repository, which drafts investment committee memos for private equity deal approval, says otherwise: "Ask for missing inputs rather than making assumptions on deal terms or returns".

Both of his gaps fall under that rule. Financing is among the deal terms the skill lists (price, structure, financing), and the downside case is part of the returns analysis (base, upside, downside). The skill tells Claude to ask him for these items, so he should be ready to supply them.